**What kind `multiple` does and does not reveal**

`multiple` is the kind that the Claude API reports when more than one edit to the already-sent prefix breaks preserved thinking on a single request, on models such as Claude Fable 5.2. It signals that several edits exist without listing them. The diagnosis header names just one cause, the one belonging to the first failing `thinking` block, so only the earliest edit is reported. To enumerate the rest, run `prefix_diff.py` on the pair of requests where the conversation first broke; that script prints a separate line for each edit.